`terminated` and idle are the two session states that can tell a reconnecting Claude Managed Agents client (beta, C# SDK) to stop. A `terminated` session always means stop. An idle means stop when three things hold: it is the newest status event, its stop reason is something other than `requires_action`, and no `user.message` or `user.define_outcome` event follows it in the history. In both cases the new stream would send nothing that ends the event loop, so the client exits without reading it.